# Claude access errors where a new credential or role does not help

Status 401 suggests replacing a key, and status 403 suggests granting a permission. The Claude API usually supports that reading: a 403 `permission_error` means that the API key may not use the resource, and the place to look is the organization's access and workspace settings in the Claude Console. Some messages, however, call for a different response.

**The browser case.** A 401 message that opens with `CORS requests are not allowed for this Organization` has nothing to do with the credential. The request carried an `Origin` header, added by the browser, and the organization or workspace has a setting that blocks direct browser calls. The suffix `because of custom retention settings` is reserved for data retention arrangements such as zero data retention (ZDR). All other blocking settings yield `because of its settings`. Because no edit to the browser request succeeds, the call has to originate from your own back end.

**The missing-route case.** On Claude Models on Google Cloud (Anthropic managed), requests pass a Google Cloud check before reaching Anthropic. For a 403 there, verify that the project has `claude.googleapis.com` enabled and that the caller's IAM role permits the request. When the 403 reads `Permission 'UNKNOWN' denied`, the route is one that Google Cloud does not offer. No IAM role resolves it, and the request's path is what needs checking.

**The conversation case.** In Claude Code and the Claude Agent SDK, a 403 can result from continuing a conversation that came from another organization. Consider the conversation's origin when a 403 appears in either tool.